**Stripping `X-Api-Key` no longer keeps my key off the request**

*We drop `X-Api-Key` on certain calls so they leave without the key. Since moving to the SDKs for Claude API version `2026-10-21`, the key is still sent. Bug?*

No. Those SDK versions put the API key in `Authorization`, so deleting `X-Api-Key` leaves it in place. Remove `Authorization` instead.

Python:

```python
extra_headers={"Authorization": omit}
```

Go:

```go
client.Messages.New(ctx, params, option.WithHeaderDel("Authorization"))
```

PHP:

```php
'extraHeaders' => ['Authorization' => null]
```

Ruby:

```ruby
extra_headers: {"authorization" => nil}
```

In PHP, if you did this for the whole client, strip the header in a middleware. There is one exception. If you removed `X-Api-Key` so that only an authentication token went out, delete that code, since dropping `Authorization` would take the token away.